Enterprise Frontier Safeguards (EFS) terms reach beyond the workspaces that you intend to cover. Once they are accepted for this Claude Platform beta, the Compliance API switches on and begins recording activity for the organization. It does the same for any other eligible organization linked to your Verification Portal (portal.anthropic.com) profile. Later links count as well: an organization linked to the profile after acceptance can also get the Compliance API.